An automation in which Claude Mythos 5.2 drives a team's own desktop, with requests going through Amazon Bedrock, rests on a combination that Anthropic does not document. The same holds for Claude Fable 5.2, and for a team's own browser in place of a desktop. The missing piece is the set of SDK classes that connect computer use or browser use to your own environment; neither model appears on Bedrock for them, so they shouldn't be counted on there.